**Q: Includes for BotDelegate.h in the Zoom plugin's Linux Video SDK example?**

Five headers and one macro come before the class. In the session-join example from the Zoom plugin (anthropics/knowledge-work-plugins), the top of BotDelegate.h reads:

```cpp
#include "zoom_video_sdk_api.h"
#include "zoom_video_sdk_interface.h"
#include "zoom_video_sdk_delegate_interface.h"
#include <stdio.h>
#include <atomic>

USING_ZOOM_VIDEO_SDK_NAMESPACE
```

Three of the includes are Zoom Video SDK headers: `zoom_video_sdk_api.h`, `zoom_video_sdk_interface.h` and `zoom_video_sdk_delegate_interface.h`. The other two are the standard headers `<stdio.h>` and `<atomic>`, and the class has a `std::atomic<bool>` member named `running_`. The macro `USING_ZOOM_VIDEO_SDK_NAMESPACE` sits on its own line after the includes and before the declaration of `BotDelegate`. An include guard, `BOT_DELEGATE_H`, wraps the whole file.